Every Monday, Priya, an office manager, opens Slack and types the same request to Claude: a summary of what happened in her facilities channel last week. She keeps a calendar reminder just so she remembers to ask, and some weeks she forgets anyway.

Priya is already using Claude Tag, which is Claude working inside Slack and called up by mentioning `@Claude`. She does not have to repeat the request by hand. Every Claude Tag use case, including catching up on a channel, can be set up to run on a schedule or to watch the channel instead of being asked each time. The feature for scheduling is routines, which turn any use case into a scheduled job. Once her weekly summary is a routine, the calendar reminder is unnecessary.